**Why an advisor request can fail over data retention**

A request that names Claude Opus 5.6 as advisor fails when the organization or workspace doesn't meet the model's retention requirement: 30-day data retention, unless the organization qualifies to use the model with zero data retention (ZDR). Claude Opus 5.5 avoids the requirement because it isn't a Covered Model, and it can advise the same executor models. This is why the beta advisor tool, where an executor consults a more capable advisor, is ZDR eligible with a qualifier: restrictions apply to Covered Models.